**Telling delete failures apart**

*I've integrated plenty of APIs, and I'd rather not branch on status alone. When deleting an RBAC group fails, is there a machine-readable reason, and where does it live?*

Look at `error.details.error_code` in the response body. The Claude API's Delete RBAC Group endpoint (`DELETE /v1/organizations/rbac_groups/{rbac_group_id}`, for Claude Enterprise organizations only) puts its specific codes in that field:

- `rbac_group_grants_owner_access`, with HTTP status 400
- `rbac_group_owner_access_unconfirmed`, with HTTP status 400
- `sandbox_egress_restricted`, with HTTP status 403

Two of them share status 400, so reading the code is how you distinguish them. Keep a fallback branch as well, because this method, like any other in the Claude API, can also return the general HTTP errors.